The judge in the Claude Cookbook guide "Retrieval augmented generation" (published July 2, 2024) is a model that grades the end-to-end evaluation of a retrieval augmented generation (RAG) pipeline. For each test question, it compares the pipeline's Generated Answer with a reference called the Correct Answer and replies in XML:

```xml
<content>
<explanation>...</explanation>
<is_correct>true</is_correct>
</content>
```

The `explanation` element holds the reasoning, and `is_correct` holds `true` for a right answer or `false` for a wrong one. In the recorded run, Claude 3.5 Sonnet served as the judge and Claude 3 Haiku generated the answers.